It is the first day of term, and a new clinic student has been given two cases but has no idea where his predecessor's notes are. In the legal-clinic plugin of Anthropic's claude-for-legal repository, the `/semester-handoff` skill stores each reviewed handoff memo in a file named for its case:

```
~/.claude/plugins/config/claude-for-legal/legal-clinic/handoffs/[semester]/[case_id].md
```

He does not need to hunt for these. The onboarding skill, `/ramp`, runs at the start of the next semester, reads the folder `handoffs/[most-recent-semester]/` under the same configuration path, and surfaces the per-case memos for the cases each new student is taking on. He reads them during his `/ramp` run and sees the memos for his own two cases.